**Getting fresh pages from Claude's web fetch tool**

*My Claude API app reads a page that updates constantly, and I'd like the current copy. Can I skip caching? I'm tempted to turn it off for every request, just to be safe.*

You can skip it. Web fetch, the server-side tool that retrieves page content, has a fetch cache, and `use_cache: false` bypasses it. The option is accepted by `web_fetch_20260309` and later versions, which includes `web_fetch_20260318`.

Don't make it your blanket default, though. Use `use_cache: false` only in two situations: the user asks for fresh content, or the page changes quickly. Your constantly updating page fits the second case. For other fetches, leave the cache in use.